Ninety saved test questions came along when a developer took over a Claude-based hiking-trail recommender. They look sensible, and running them unchanged before a model migration would be quick.

Those questions belong to an existing eval: inputs, a runner that sends them through the Claude app, and a grader. How much to reuse is decided after two steps. The developer reads the cases, then audits all three parts (cases, runner and grader) for task design, harness design, metrics hygiene, grader design, and whether the eval can detect the change being made. The findings get reported before the reuse decision.

One question can't be settled by reading: whether the inputs still represent real traffic. The developer asks the app's owner directly instead of inferring it, and asks in the same conversation where the expected outputs came from.